Before an email is sent, a message is posted or a file is shared, Claude Cowork by default has Claude stop and wait for approval. That behavior covers each action touching the outside world and belongs to the permission mode named "Ask before acting". A user who trusts the tools and the task can switch to the other mode, in which Claude proceeds with those actions without pausing, although it continues to ask before permanently deleting a file. That second mode is called "Act without asking".